**Decision guide: picking an object in the Claude organization Analytics API**

Start from the question being asked, then find the matching type in Claude's organization Analytics API.

**"What happened across the organization each day?"** Call `GET /v1/organizations/analytics/summaries`, which returns organization-wide summaries for a date range. Every day in the `/summaries` response appears as an `AnalyticsSingleDayActivitySummary` entry.

**"How were chat projects used?"** Look at `AnalyticsProjectActivity`, which contains per-project activity for a given day. If the numbers need splitting, `AnalyticsProjectGroupBy` permits only `"rbac_group_id"` or `"user_id"`, so a breakdown by product is not an option for projects.

**"How did one person use Office Agent?"** For a single user on a given day with a breakdown by Office product, use `AnalyticsOfficeMetrics`. For that user's activity inside one Office product, use `AnalyticsOfficeProductMetrics`.

**"Was a skill used in chat or in Cowork under Chat and Cowork unified?"** `AnalyticsSkillChatCoworkUnifiedMetrics` answers this for one day. Read `chat` for use in chat conversations and `sessions` for use in Cowork sessions.

**"Which items rank highest?"** Sorting direction is governed by `AnalyticsOrder`, whose values are `"asc"` and `"desc"`. Naming a metric in `order_by` makes `desc` the default, giving a top-N ranking. For the endpoint's sort column, `asc` is the default. If `order_by` is left out, the direction is applied to the endpoint's default sort field.